Firmware for a smart-thermostat maker lives on GitHub, and an engineer wants a PHP setup script that defines an agent able to use GitHub's hosted tools. A personal token is ready, but it is unclear where it belongs.

In Claude Managed Agents the agent declares GitHub's MCP server and lists a toolset for it. The Claude PHP SDK (1.0.0+) version looks like this, using classes from `Anthropic\Beta\Agents`:

```php
$agent = $client->beta->agents->create(
    name: 'GitHub Assistant',
    model: 'claude-opus-5-6',
    mcpServers: [
        BetaManagedAgentsURLMCPServerParams::with(
            name: 'github',
            url: 'https://api.githubcopilot.com/mcp/',
        ),
    ],
    tools: [
        BetaManagedAgentsMCPToolsetParams::with(mcpServerName: 'github'),
    ],
);
```

The `mcpServerName` value repeats the server's `name`. Nothing in this definition carries auth: credentials go in a vault, which a session attaches through `vaultIDs:`. Agents are persistent, so this call runs once during setup and the engineer stores the returned ID.